`schema_enforcement_failed` signals that Claude's output never matched the schema, and a streaming loop over the Claude TypeScript SDK's beta tool runner should stop when a turn reports it as `stop_reason`. The same goes for `refusal`. A plain text answer cut short by `max_tokens`, with no tool call in the turn, needs no handling: the runner returns the truncated text as the final message.

```typescript
for await (const messageStream of runner) {
  const message = await messageStream.finalMessage();
  if (message.stop_reason === "refusal") break;
  if ((message.stop_reason as string) === "schema_enforcement_failed") {
    throw new Error("output never matched the schema");
  }
}
```